A sandbox's working directory holds the files of an agent in self-hosted Claude Managed Agents, and on Kubernetes and Docker Compose its path is `/workspace`. No API serves this directory. How files enter and leave therefore depends on what runs the sandboxes, and there are three cases: Kubernetes or Docker Compose, a worker that you start, and a container that you start for each session.